An open-source maintainer uses Claude Code to pull a contact address out of a project's README. He marked the field as an email address in his schema and planned to delete his own address check, assuming malformed values could no longer get through.

He should keep the check. Claude Code's `--json-schema` flag, used with `claude -p --output-format json` to get output that conforms to a JSON Schema, accepts schemas containing the `format` keyword. It treats `format` as an annotation, however, and doesn't enforce it:

```bash
claude -p "Extract the contact address from README.md" \
  --output-format json \
  --json-schema '{"type":"object","properties":{"contact":{"type":"string","format":"email"}},"required":["contact"]}'
```

This command is accepted, but `"format": "email"` gives no guarantee that the string in `structured_output` is a well-formed address. His script has to validate that itself.